**`_meta` on MCP requests**

`_meta` is the request metadata of the Model Context Protocol (MCP). In specification version 2026-07-28 it consists of fields such as `io.modelcontextprotocol/protocolVersion`, `io.modelcontextprotocol/clientInfo` and `io.modelcontextprotocol/clientCapabilities`. Every request MUST include the required `_meta` fields. Paginated list requests are covered by that rule too, whether they are the first call without a cursor or a later call that carries one.